Version 1.35.0 of the Anthropic Ruby SDK was released on 2026-04-16 and added token budgets and `user_profiles`, along with the `claude-opus-4-7` model. User profiles received further changes in later Ruby SDK releases, including updates in version 1.63.0 (2026-08-18) and the `external_user_onboarded_at` field in version 1.68.0 (2026-09-01).